A maintainer of an open-source database driver strips chatty endings from a triage bot's replies with regular expressions. A stricter closing instruction in the prompt fits better. Anthropic used this one on Claude Sonnet 5 in its 20-issue triage measurement:

```
4. Finish with exactly one line in this form: DECISION | LABEL | REASON where DECISION is one of: triage-now, needs-info, close-duplicate; LABEL is one of: bug-confirmed, needs-more-info, duplicate-candidate, feature-request, upstream-issue, perf, ui-polish; REASON is one clause under 15 words. Output nothing after that line.
```

The instruction fixes the shape at a single pipe-separated line, limits DECISION and LABEL to closed lists, holds REASON to one clause under 15 words, and forbids any trailing text. With prompt caching on, it cost 13% less per run than Anthropic's two-line original. The maintainer can keep the structure and substitute the project's own decisions and labels in the two lists.